An organization webhook endpoint (beta) on Claude Platform has its fields split between two keys under customer-managed encryption keys (CMEK):

- **Customer's key:** the name, the description, and the signing secret, provided the organization's Default Workspace uses a key.
- **Anthropic's key:** the endpoint URL, the event types, and every other field.

The Default Workspace condition applies to all three fields in the first group.